Figure checking is a follow-up that Claude in Claude.ai can perform after verifying a paper's statistics. Claude compares the graphs, charts and tables in the manuscript with the raw data values to catch misrepresentations or errors. A sample request reads: "Check that all bar heights, error bars, and data points in Figure 2 match the actual data values. Show me any discrepancies."